# Worked example: rebuilding a nesting tree from a Claude Code stream

Suppose a script runs Claude Code non-interactively with subagent forwarding turned on:

```bash
claude -p "Review this repository" --output-format stream-json --verbose \
  --include-partial-messages --forward-subagent-text
```

With that flag, or with `CLAUDE_CODE_FORWARD_SUBAGENT_TEXT`, messages are forwarded from subagents at every depth, whether the Agent tool spawned them or they began as a forked skill (a skill that runs in a subagent).

In this run, Claude calls the Skill tool from the main conversation to start a forked skill. Call the ID of that `tool_use` block A. The skill then calls the Agent tool, producing a `tool_use` block with ID B.

1. Messages with A in `parent_tool_use_id` belong to the forked skill. They stream in while the skill works, just as they would for a subagent started by an Agent call from the main conversation.
2. One of the messages in run A contains the `tool_use` block whose ID is B, which makes run A the parent of run B.
3. Messages with B in `parent_tool_use_id` belong to the nested subagent.

The tree is therefore main conversation, then run A, then run B.

Each layer depends on the Claude Code version. Run A's `tool_use` and `tool_result` blocks need v2.1.86 or later, and its first `user` message plus its text and thinking blocks need v2.1.265 or later. Run B needs v2.1.275 or later, as does any forked skill started inside a subagent or another forked skill. Had the skill been started by passing `/<skill-name>` as the prompt, its messages would need v2.1.287 or later.